**Does a Claude Managed Agents agent need helpers defined before it can start workflow runs? I haven't built any yet, and I'm working in Python.**

No. Dynamic workflows, where the agent writes a program that runs many agents in phases, need neither a roster of delegates nor an advisor. This call is enough:

```python
agent = client.beta.agents.create(
    name="Contract Reviewer",
    model="claude-opus-5-6",
    system="You review contracts. When you're asked to review more than a few contracts, start a workflow run that reads them in parallel and combines the findings. Review one or two contracts yourself, without a run.",
    tools=[{"type": "agent_toolset_20260401",
            "default_config": {"permission_policy": {"type": "auto"}},
            "configs": [{"name": n, "enabled": False} for n in ("web_fetch", "web_search")]}],
    multiagent={"type": "multiagent_20261001", "workflows": {"type": "enabled"}},
)
```

The Python SDK sets the `managed-agents-2026-04-01` beta header for you, and its types for this block need release 1.13.0 or later. Amazon Bedrock accepts only the older `coordinator` type. Set a session budget as well, because every agent in a run uses tokens.